A developer building a story generator on Claude Platform (API) with Claude Sonnet 4.6 has changed `temperature` from its default while tuning the output. His team also expects the stories to carry Claude's invisible, machine-readable mark of AI-generated text.

That mark is the embedded text watermark, and on some models the request settings affect it. With Claude Opus 4.6, Opus 4.5, Opus 3, Sonnet 4.6, Sonnet 4.5 and Haiku 4.5, output may not reliably carry the watermark when `temperature`, `top_p` or `top_k` has a non-default value. He has two ways around this. He can leave all three parameters at their defaults on Sonnet 4.6, or he can move to a supported model without this caveat, such as Claude Sonnet 5 or Claude Opus 4.7.